# Lab exercise: define, sync and inspect a multi-agent setup

**Goal.** Turn a single Claude Managed Agents (beta) agent into one that coordinates subagents, keep its definition in version control, and examine a run. You need the `ant` CLI and access to the Console.

**Part 1: put the definition in files.** Write the agent's files in `agents/<agent-name>/`. Environments and skills can be tracked as version-controlled files too. Sync them:

```
ant apply
```

The command uses `claude-lock.json`, where the agent's ID is recorded. From now on, change the agent by editing its file, since an update made elsewhere makes the next `ant apply` refuse to run.

**Part 2: enable coordination.** Multi-agent behavior is a setting on the agent, with this shape:

```
multiagent: {type: "multiagent_20261001", subagents: {...}, workflows: {type: "enabled"}}
```

Fill in `subagents`, add the system-prompt line that says when to start a run, and apply again. Multi-agent work brings two things to watch for: session threads and cross-posted tool confirmations.

**Part 3: start a session.** A session is one run of the agent. The `ant` CLI can drive the API directly from the shell, and it offers `@file` inlining and `--transform`.

**Part 4: inspect the result.** This part needs no code. Open the Console session viewer and record the following:

1. The threads that the session shows.
2. The per-tool stats.
3. The cost.
4. One notable moment in the transcript.

**Hand in** your four notes and a deep link to that moment, formed with `?event={event_id}`.